About every 10 minutes, Claude Code looks for changes to the skills in the Claude account you signed in with, following an initial sync at the start of the session. Data moves in a single direction, so the account is read and nothing in it is modified. This applies from Claude Code v2.1.273 and not to sessions that use an API key or a cloud provider like Amazon Bedrock. Skills fetched on this schedule are listed in Claude Code under "claude.ai sync."